**Pointing a Claude Code mod at its entry point**

The location of a Claude Code mod's entry point, the hooks module, is given as a single path inside an array. That path is resolved relative to the file that contains it, so a module at `hooks/register.js` is written as `./register.js`:

```json
"modules": ["./register.js"]
```

The array is named `modules`, and the file holding it is `hooks/hooks.json`. If the plugin also has settings hooks, they can go under `hooks` in that file.